**Am I right that Zoom AI Companion can write the recap and the follow-up list, so nobody has to take notes?**

Yes, that is the stated purpose of two features of Zoom AI Companion, Zoom's AI assistant: Meeting Summaries and Meeting next steps. According to Anthropic's case study on Zoom, Claude helps generate automated recaps and next steps so that participants can stay fully engaged during a meeting without worrying about note-taking. The case study presents this as a response to time lost to meetings, because employees can put their attention on strategic discussion instead of documentation. Claude does this work as one of several models in Zoom's federated approach, which also draws on other third-party models.